**Allowed to start, blocked halfway**

Tomás, a security analyst, was asked to give each team at his company its own level of Claude access. He began the setup, then found he could neither switch on a feature for the whole organization nor change a colleague's role.

Setting up role-based permissions in a Claude Enterprise organization takes Owner or Primary Owner access, or a custom role in which Identity & Access is set to Manage. Tomás has the custom role, which covers only part of the work. Two steps ask for more:

- Enabling a feature at the organization level requires the Owner role.
- Changing member roles requires User Management set to Manage.

Tomás therefore needs an Owner to turn on the organization-level features, and he needs User Management set to Manage before he can change anyone's role.